Passkeys and hardware security keys are the sign-in methods Anthropic recommends for every account that supports them. The recommendation appears in "Preparing your security program for AI-accelerated offense," among the actions for small organizations, solo developers and open-source maintainers without a security team. Anthropic's reasoning is that "SMS codes can be intercepted and passwords get reused; a hardware key cannot be phished."